**The manual client-tool loop in the Claude API**

The manual loop is the code a developer writes to answer client tool calls when a response's `stop_reason` is `tool_use`. It has five steps:

1. Run the tool named by each `tool_use` block, passing its `input`.
2. Build a new request that retains the earlier messages and adds the response's `content`, unmodified, as an `assistant` message.
3. Add a `user` message holding the `tool_result` blocks.
4. Send it with the same `tools` as the first request.
5. Start again if the new `stop_reason` is also `tool_use`.